Five minutes before a meeting, a platform lead named Rashid is asked what the support team's Claude Tag Bundle currently contains. He has a terminal open and no wish to write a program for a single lookup.

One curl command to the Claude API's beta Get Bundle Plugins endpoint does it. The endpoint returns the identifiers of the Plugins that a Bundle holds. Rashid sets `BUNDLE_ID` to the Bundle's identifier, which starts with `capp_`, sets `ANTHROPIC_API_KEY` to his API key, and runs:

```bash
curl https://api.anthropic.com/v1/organizations/claude_tag/bundles/$BUNDLE_ID/plugins \
    -H 'anthropic-version: 2026-10-21' \
    -H 'anthropic-beta: experimental-claude-tag-2026-10-21' \
    -H "Authorization: Bearer $ANTHROPIC_API_KEY"
```

The request is a GET, so it needs no method flag in curl. The `Authorization` header uses double quotes so that the shell fills in the key. The answer is in the response's `plugin_ids` array.